No `bash`, no web tools, the remaining built-in tools on: a Claude Managed Agents agent (beta `managed-agents-2026-04-01`) with that profile needs a single object in its `tools` array.

```json
{"type": "agent_toolset_20260401", "default_config": {"enabled": true, "permission_policy": {"type": "auto"}}, "configs": [{"name": "bash", "enabled": false}, {"name": "web_fetch", "enabled": false}, {"name": "web_search", "enabled": false}]}
```

The object also applies the `auto` policy, so a tool call may stop and wait to be approved. Choose `deny` for such a call when the run has no one watching it, and do not approve every one with `allow`. The object's type, `agent_toolset_20260401`, names the agent toolset.